One rate-limit response was enough to lose an appointment lookup at a veterinary clinic: the scheduler's client logged the error and never delivered the answer to its agent.

Claude Managed Agents' TypeScript reference custom tool loop (`@anthropic-ai/sdk` 1.19.0 or later, beta namespace) sorts a failed `sessions.events.send` into three outcomes, inside a `while (true)` loop:

```typescript
if (signal.aborted || !(error instanceof Anthropic.APIError)) throw error;
const status = error.status ?? 500;
if (status === 401 || status === 403) throw error;
if (status < 500 && ![408, 409, 429].includes(status)) return; // drop
await sleep(10_000, undefined, { signal }); // then retry
```

An aborted signal, an error that isn't an `Anthropic.APIError`, a 401 or a 403 is rethrown. Statuses 408, 409, 429 and 5xx are retried after 10 seconds, and a missing status counts as 500, so the clinic's 429 gets another attempt. Any other status below 500 drops the event, since a retry can't change that answer, as with an archived session.